To explain why a maintenance agent's action was or wasn't permitted, a hotel chain's C# developer keeps a second copy of the permission rules and replays them after the fact. The copy keeps drifting out of date.

Claude Managed Agents (in beta, header `managed-agents-2026-04-01`) records the evaluation on the call itself. Two events carry it: `agent.tool_use`, for prebuilt agent tools such as bash or file operations, and `agent.mcp_tool_use`, for MCP server tools. Each includes `evaluated_permission` and usually `evaluation`, which show how the call was evaluated.

In C# and Go the names are `EvaluatedPermission` and `Evaluation`. Java and PHP spell the first one `evaluatedPermission`. Since `evaluation` is usually present but not always, the C# code should handle its absence.

The results of those calls arrive separately, as `agent.tool_result` for prebuilt tools and `agent.mcp_tool_result` for MCP tools.